An administrator at a publishing house is reconstructing which projects existed last year. Three Workspaces that the team retired in the autumn never show up when he queries the Claude API, and he wonders whether they were wiped.

The likely explanation is a default. The List Workspaces endpoint of the beta organization API, `GET /v1/organizations/workspaces`, leaves archived Workspaces out unless asked otherwise. The optional boolean query parameter `include_archived` defaults to `false`; setting it to `true` adds archived Workspaces to the response.

```bash
curl "https://api.anthropic.com/v1/organizations/workspaces?include_archived=true" \
    -H 'anthropic-version: 2026-10-21' \
    -H "Authorization: Bearer $ANTHROPIC_API_KEY"
```

This switch covers only archived Workspaces. The organization's default Workspace has its own parameter, `include_default`, which is also `false` unless set, so a history that needs both kinds passes both parameters as `true`.